**Q: I'd like to run the intervention step of the clinical-trial-protocol skill, but I'm not sure what has to be in place first. Which files does it look for?**

Step 3 of the clinical-trial-protocol skill in Anthropic's anthropics/healthcare repository needs four waypoint files, meaning files kept in the `waypoints/` folder that carry work between steps:

- `waypoints/intervention_metadata.json`, which must contain the `protocol_template` field from Step 2
- `waypoints/01_clinical_research_summary.json`
- `waypoints/02_protocol_foundation.md`, which holds Sections 1-5 from Step 2
- `waypoints/02_protocol_metadata.json`, which must show `step_2_status: "completed"`

For two of them, existing on disk is not enough. The intervention metadata has to include the template field, and the protocol metadata has to record Step 2 as finished.